**The sign-in screen for Claude Platform on AWS offers Admin or Developer. What's the actual difference, and does Admin let me manage everything?**

Those are the only two Claude Console roles on Claude Platform on AWS. Admin opens all of the Console pages and settings that are available on this platform. Developer gives read access to usage, cost, and rate limit information.

The role isn't the whole picture, though. On pages such as **Workspaces**, **Agents**, and **Credential vaults**, the IAM policies of the principal you signed in as decide what you can see and manage, and that holds for both roles. An Admin whose IAM policies are narrow is still limited on those pages, so check the policies when something there is missing or blocked.